Sending a reviewed contract down the right approval path is part of the workflow only when a Contract Lifecycle Management (CLM) system is connected via MCP, under the instructions of Anthropic's Legal Productivity Plugin. Without that connection, Claude is told to leave the routing work out. The conditional stage comes eighth in the workflow of the plugin's `/review-contract` skill, found in the anthropics/knowledge-work-plugins repository, and it carries the heading "Step 8: CLM Routing (If Connected)".